**Q: How does a professor first set up the Legal Clinic plugin for Claude, and what gets asked?**

Setup runs through the cold-start-interview skill, which is the professor's one-time clinic setup in the Legal Clinic plugin. The interview covers the clinic's practice areas, its jurisdiction and its supervision style. Supervision style has three options: a formal review queue, configurable flags, or a lighter-touch approach. The professor also uploads the handbook or rules at this stage. The skill writes a file named CLAUDE.md. For a later change to a single setting, the plugin has a separate skill, customize, so the interview does not need repeating.